**Which setting shuts off the risk detection feature at the server level in self-hosted Claude Managed Agents? And is there an order of operations I should respect?**

The setting is `serve` under `risk_detection` in the settings file, and the order matters:

1. Resume any paused agents that you want to run again. An administrator clicks **Resume** on each agent's page. Do this first, because the console can't resume them after the feature is off on the server.
2. Set `serve: false` under `risk_detection` in the settings file.
3. Apply the change.

On Docker Compose, a `CMA_RISK_DETECTION__SERVE` line in `.env` overrides the file, so delete that line and follow the Docker Compose restart step.